Claude for iOS earlier than version 1.260916 sends chat search terms in the request URL. In a Claude Enterprise organization that uses a customer-managed encryption key (CMEK), those terms might be recorded in logs outside the key. Updating to 1.260916 or later keeps chat search terms out of the URL. The search panel in the app's side menu is a separate case: it's one of the search boxes that look up items by name, which send typed terms in the URL.